Regional field guides are the main product of a birdwatching app, and Claude writes each one as a single long turn. The developer never built logic to continue a paused guide, because the SDK does it for him. After a few guides cost more than expected, he lowered `max_tokens` and wondered whether that was the right knob.

The feature at work is Resumable Messages, in beta on Claude Platform, where a paused turn continues through further requests called resuming requests. `max_tokens` limits only one request, and so do `server_timeout_minutes` and a server tool's `max_uses`. None of them bounds the turn as a whole.

When the SDK resumes automatically, the spending control to set is the SDK's limit on resuming requests. Adding up `usage` and stopping at a limit of your own is the approach for code that resumes every pause itself.